**Q: I set `inferenceVertexRegion` in our Claude Desktop on 3P config so that requests to Claude Models on Google Cloud (Anthropic managed) go to a particular region. That should work, shouldn't it?**

It won't change where requests go. For this provider, Claude Desktop on 3P sends everything to the `global` location at `claude.googleapis.com`. That holds even when `inferenceVertexRegion` or `inferenceVertexBaseUrl` is set, so neither key redirects the traffic. Every workspace on this service also has `global` as its read-only default inference geography. If you need to choose an inference region, the provider to use is Google Cloud's Agent Platform (formerly Vertex AI), which Google manages.